# How to fail a CI job on MCP server performance

A completed MCP Inspector load run exits `0` whatever its error rate, so CI passes a struggling server unless you add a threshold. Thresholds gate the job through the exit code, with no summary parsing.

1. Pick the limits. Each flag exits `10` when breached:

| Flag | Breached when | Envelope `code` |
| - | - | - |
| `--load-max-error-rate <fraction>` | Failed share is above it (`0` to `1`) | `load_error_rate_exceeded` |
| `--load-max-p50 <ms>` | p50 is above it | `load_p50_exceeded` |
| `--load-max-p95 <ms>` | p95 is above it | `load_p95_exceeded` |
| `--load-max-p99 <ms>` | p99 is above it | `load_p99_exceeded` |
| `--load-min-throughput <n>` | `okThroughput` is below it | `load_throughput_below` |

2. Add them to the command. This one fails if more than 1% of calls fail or p99 is above 250 ms:

```bash
mcp-inspector --cli <server> --method tools/call --tool-name search \
  --tool-arg query=mcp --load --load-requests 1000 \
  --load-max-error-rate 0.01 --load-max-p99 250
```

3. Mind the boundaries. A value equal to the limit passes. The error check divides `toolErrors` plus `errors` by `requests` exactly and ignores the rounded `errorRate`, so `--load-max-error-rate 0` fails on one failed call. Latency and throughput checks count successful calls only. A run with no successful call has no latency to compare, and it fails.

4. Read the output. The full summary prints first, and a breach follows it with an error envelope on stderr. The message lists every breach, while `code` names the first in the table's order.

An exit of `5` is a different problem. It means the tool was missing at the lookup made before timing begins.